**Q: Does the default PIA from the privacy-legal plugin just end in approve or reject?**

It offers more than a binary choice. The recommendation section of the default Privacy Impact Assessment (PIA) template in the pia-generation skill, from Anthropic's claude-for-legal repository, has four possible outcomes:

```markdown
[APPROVED / APPROVED WITH CONDITIONS / CHANGES REQUIRED / NOT APPROVED]

**Conditions (if any):**
- [ ] [specific thing that has to happen before launch]

**Sign-off:** [name, date]
```

Any conditions appear as a checklist, each item a specific thing that must happen before launch. The section closes with a sign-off carrying a name and a date. The skill itself does not approve the processing; a human signs the PIA.